Developers who need Claude Fable 5.2 to produce output more quickly, and who accept paying a premium for it, have an option for their Messages API requests. The model `claude-fable-5-2` has a comparative latency rated Moderate relative to the current lineup. The feature that trades premium pricing for quicker output from it is called fast mode.